`parsed_output`, called on the message that `client.messages.create` returns in the Claude Ruby SDK, holds a structured outputs response (one that follows a JSON schema) as an instance of the model class given in `output_config`. Nested models are instantiated as well, so the `numbers` array below contains `FamousNumber` objects.

```ruby
class FamousNumber < Anthropic::BaseModel
  required :value, Float
  optional :reason, String, doc: "why is this number mathematically significant?"
end

class Output < Anthropic::BaseModel
  required :numbers, Anthropic::ArrayOf[FamousNumber], min_items: 3, max_items: 5
end

message = client.messages.create(
  model: Anthropic::Model::CLAUDE_OPUS_5_6,
  max_tokens: 1024,
  messages: [{ role: "user", content: "give me some famous numbers" }],
  output_config: { format: Output }
)

message.parsed_output
# => #<Output numbers=[#<FamousNumber value=3.14159... reason="Pi is...">...]>
```